**`OfAuto` doesn't exist in my Go build. Am I misremembering how to set the Claude Managed Agents `auto` policy? A colleague needs the Java form too.**

The name is right, so check your SDK version. The type for `auto`, the permission policy under which the server evaluates each tool call, is available in the Go SDK from 1.72.0, as an arm of the `PermissionPolicy` union:

```go
OfAuto: &anthropic.BetaManagedAgentsAutoPolicyParam{}
```

The Java SDK has it from 2.63.0, set through a builder:

```java
.permissionPolicy(BetaManagedAgentsAutoPolicy.builder().build())
```

On a release older than those, either upgrade the SDK or build the request with cURL or `ant`, where the policy is written as `{"type": "auto"}`.